**Why Claude reads mail and Teams chats without a prompt**

Unprompted reading of files, Teams chats, calendars, and mail in Claude Desktop chats and tasks can occur when an organization hosts its own Microsoft 365 server in a third-party (3P) deployment. Marking the read tools `ask` in `toolPolicy` restores the question. What triggers the behavior, added on 2026-12-31 in v20.12914.0, is the name of the server's `managedMcpServers` entry. Variants with different capitalization, `-`, or `_` count as matches for the two names, Microsoft 365 and `m365`.